**Q: I cloned a repo whose `.claude/settings.json` allows unsandboxed commands. I always assumed project settings beat my personal ones, so am I stuck with that?**

For this key you are not. Claude Code accepts `sandbox.allowUnsandboxedCommands` in any settings file: user (`~/.claude/settings.json`), project (`.claude/settings.json`), local (`.claude/settings.local.json`), or managed. The key decides whether Claude may retry a command outside the sandbox. A `false` in user settings, in `--settings`, or in managed settings wins over a project's `true`.

Check your version, because the override from user settings requires Claude Code v2.1.285 or later. Put this in `~/.claude/settings.json`:

```json
{
  "sandbox": {
    "allowUnsandboxedCommands": false
  }
}
```